A Claude Tag direct message (DM) and a team channel are kept apart in both directions. No channel can see your DM, so nothing you do there reaches the team's channels. A channel's connections, in turn, stay with that channel. Systems connected to a team channel, like the CRM or the tracker, are not available in a DM, and questions about them get thinner answers there.